A product manager at a coffee-subscription company asks a developer a yes-or-no question: are the packaging and screen concepts we made with Claude under our own encryption key? The developer finds that the answer depends on where each concept lives.

The company has Claude Enterprise with customer-managed encryption keys (CMEK), which encrypt Claude data with a key the organization supplies. Claude Design content in conversations and in the **Artifacts** tab is encrypted under that key. Data from the standalone Claude Design app at claude.ai/design, which is retired, might not be.

So the developer sorts the concepts by origin. Those in chats or the **Artifacts** tab get a yes. Those from claude.ai/design get "not necessarily," with a pointer to the support article "Move from standalone Claude Design to Claude," which explains what happens to that data.